**Q: If I change my mind after connecting my bank to Claude, I can just disconnect it, can't I?**

Yes. In Personal Finance in Claude, you can unlink an account at any time, and once you do, Claude can no longer see that account's data.

While an account is linked, Claude has read-only access to the bank's name, the account's name, type, and last four digits, its balances and credit limits, and up to two years of transactions. Unlinking ends Claude's view of that account's data. For the related question of how your data is used and kept, Anthropic points to the Help Center, and it gives further privacy details in the Privacy Center.